Devon is in his first year of law school and keeps freezing when the contracts professor calls on him. He wants practice that makes him reason through a problem himself, since a finished answer on a screen will not help him in class or on an exam.

The `law-student` plugin in Anthropic's Claude for Legal repository is built for that. It offers Socratic drilling, case briefing, outline building, IRAC grading, cold-call prep, flashcards, bar prep, exam forecasting and study planning. Cold-call prep and Socratic drilling address his classroom problem, while outline building and exam forecasting apply later in the term.

The repository's README describes the plugin as "Learning mode, not answer mode" and says it never writes the answer for the student. A classmate hoping to receive a completed essay would therefore not get one from it.